An empty `{}` as tool input after streaming from Claude in Java may mean that the real arguments were lost. Truncated input and input that isn't valid JSON both appear in that form in the message that the Claude Java SDK's `MessageAccumulator` assembles from stream events. Before executing any tool from such a message, look at the input and at `stopReason()`.

```java
Message message = accumulator.message();
System.out.println(message.stopReason());
```